# Decision guide: chargeback markups on a Claude apps gateway

**Do you want to meter more than the provider charges?** An internal chargeback rate is the typical case. Set `multiplier` in the `pricing` block of `gateway.yaml` above 1, to a maximum of 10. This meters 120% of the price:

```yaml
pricing:
  multiplier: 1.2
```

Every gateway replica must run Claude Code v2.1.271 or later.

**Do you enforce spend limits?** When the file has an `admin:` block, the markup counts against those limits too. At `1.2` the meter records 120% of the price, and developers hit their caps earlier.

**Should developers see the marked-up figures?** A gateway server on v2.1.268 or later copies its `pricing` rates into the `managed` policies it serves (managed settings assigned by identity provider group), as the `modelPricing` setting. Developers matched by a policy see those rates in `/usage`, the status line and OpenTelemetry. Clients apply `modelPricing` from Claude Code v2.1.242, but displaying a markup takes v2.1.271 or later. Anyone matching no policy gets no managed settings and continues to see list price.

**Does one group need different treatment?** Choose per policy, in its `cli` block:

| Goal | Setting in the policy's `cli` block |
| - | - |
| Receive the gateway's rates | Leave `modelPricing` unset |
| Stay at list price | Set `modelPricing` to `{}` |
| Use the policy's own rates | Set `modelPricing` with its own `multiplier` or `overrides` |

In the third case the policy's `modelPricing` is kept whole. The gateway merges none of its own rates into it.